**Q: Do Managed Agents session transcripts disappear on their own when a session ends? I figured zero data retention covered that, vaults included.**

They don't. In Claude Managed Agents (beta, header `managed-agents-2026-04-01`), a session is a stateful resource, and its transcript stays until you delete it.

Zero data retention (ZDR) isn't the default answer here either. Managed Agents isn't eligible for ZDR, and that includes vaults, the feature that holds your end users' third-party credentials. There is a single exception: self-hosted Managed Agents under Legacy ZDR. If you want a transcript gone, delete it yourself.